**The connection check in Claude Tag's Connect a gateway dialog**

The connection check is the test that the **Connect a gateway** dialog runs in Claude Tag's Federated agent access, the admin page for connecting gateways and cloud identities. It sends an empty `POST` to the gateway address itself, twice, adding nothing after the host. One request carries a token whose subject isn't your organization, and the gateway has to refuse it with 401 or 403. The other carries a token for your **Control subject**, and the gateway has to answer it with a 2xx status. Passing takes both answers.